Back from a month of leave, a construction project manager needs the latest on a school renovation that was discussed in many Grain-recorded meetings while he was away. A single call will not tell him, because plans shifted from week to week. The `where-things-stand` component of Meeting Memory by Grain, a plugin in the Claude marketplace, is described in its listing as reconstructing current state from Grain meetings over time. It is meant for cases such as a user asking where things stand or what the latest is on an account, project, topic or person, or wanting to catch up after time away. His request fits twice, since he is asking about a project and returning from an absence.